Linking a virtual private cloud (VPC) to Claude's Anthropic-operated endpoint on AWS has a supported method. A team whose services live in a VPC and call Claude Platform on AWS can connect that VPC to the platform endpoint with an AWS networking service. The service that Claude Platform on AWS supports for this connection is AWS PrivateLink.